Three different Claude models power the tiers of a garden-design app, and its developer wants the agent on each tier to post brief notes during long tool runs. Before writing the loop, she needs to know which model IDs can do it.

The feature is thinking progress updates (`display: "updates"`), a beta enabled by `thinking-display-updates-2026-08-18`. It also underlies the pattern of counting silent steps and reminding a quiet agent to speak. These models support it:

- Fable: `claude-fable-5-2`, `claude-fable-5-1`, `claude-fable-5`
- Mythos: `claude-mythos-5-2`, `claude-mythos-5-1`
- Opus: `claude-opus-5-6`, `claude-opus-5-5`
- Sonnet: `claude-sonnet-5-6`, `claude-sonnet-5-5`

She can compare each tier's model ID with those nine. If a tier runs Claude Sonnet 5.5, reminders to speak need a cap of two or three, since that model can read frequent text after tool results as a prompt injection.